At a trade fair, a coffee-equipment vendor's browser demo stops answering around 11 a.m. The developer is puzzled: at 9 a.m. he generated a temporary key for Claude and asked for ten hours, enough to cover the day. The AWS credential he used to generate it had two hours left.

A short-term API key on Claude Platform on AWS, passed to the client as `api_key` where SigV4 signing isn't practical, lives for the lesser of three limits: the requested duration, the underlying credential's expiry, and 12 hours. His limits were ten hours, two hours and 12 hours, so the key lasted two. It can never outlive the credential behind it. For tomorrow he should mint the key from a credential that stays valid for the full ten hours. Asking for 24 hours to span both days wouldn't work, because 12 hours is the ceiling.